Standard approval, counsel review and full review are the three categories into which the Legal plugin for Claude sorts incoming non-disclosure agreements (NDAs). The sorting is a rapid pre-screening step, and like the plugin's other outputs it should be reviewed by licensed attorneys. An in-house legal team runs it with the command `/triage-nda`.